**Two consequences of one storage change**

A Claude workspace can lose its place on Enterprise Frontier Safeguards (EFS, currently in beta) and get a new data destination from a single Admin API edit. Unless the workspace goes back to Legacy Zero Data Retention (ZDR), Sealed Safety Data produced after the edit takes effect is sent to Anthropic-managed storage instead of your Amazon S3 bucket. The edit in question is switching `safeguards_storage`, a field of `inference_data_privacy`, to type `internal`.